For an optional organization plugin to stay with a user when Claude Desktop 5.11492.0 or later migrates to the Enterprise Admin Console with automatic import on, the organization must offer it from one of three places: its plugins directory, a marketplace served by its inference gateway, or a marketplace at the same repository or URL as before. Users' own uploaded plugins and saved skills depend on two configuration keys instead. Uploaded plugins are skipped when `userPluginUploadsEnabled` is `false`, and saved skills are skipped when `skillCreationEnabled` is `false`. Items skipped this way aren't migrated by a later settings change.